A stamp-collecting marketplace has hundreds of `.text` and `.parse()` uses: date parsers, HTML nodes, Claude's content blocks. Moving to 1.x of the `anthropic` Python SDK, the developer needs to know which of them the new response behavior touches.

Only values that originate from a `.with_raw_response.` call are affected. In 1.x that accessor returns `APIResponse` or `AsyncAPIResponse`, where `.text` is a method and async body reads are awaited. The way to find the edits is to start at each such call and follow its result through variables, return values and test fixtures.

```python
async def fetch():
    return await client.messages.with_raw_response.create(...)

raw = await fetch()
message = await raw.parse()  # traced to .with_raw_response: edited
text = "".join(b.text for b in message.content if b.type == "text")  # b.text: untouched
```

`.parse()` and `.text` on unrelated objects stay as they are, and a body read must never be awaited twice.